Before using a Claude Code plugin whose Model Context Protocol (MCP) server takes a token, a user needs to know which environment variables to set, how to get the token, and what permissions it must have. Plugin authors should always put this in the README. A template covering those three points appears under "Documenting Token Requirements" in the authentication reference of the mcp-integration skill, part of the plugin-dev toolkit.